Menu data for a noodle-bar chain sits in a GitHub repository, and head office approves price changes by reviewing them there. The developer attached the repository to an agent and assumed that proposing changes for review came with it.

It does not. In Claude Managed Agents, a `github_repository` resource mounts the repo into the session's sandbox, and that mount is filesystem-only. The agent can open and change the menu files, but the mount offers no way to create a pull request.

Opening one takes the GitHub MCP server, which connects the agent to GitHub as a third-party service and supplies the `create_pull_request` tool. The developer declares that server in the agent config alongside the mount and collects a vault credential for it at session setup. With both in place, the agent edits in the mount, pushes its branch with `bash` and calls `create_pull_request`.